**Q: What's inside each entry of an MCP toolset's `configs` list in the Anthropic Terraform provider?**

In the `anthropic_beta_agents` data source, `items.tools.mcp_toolset.configs` is an attributes list, and every entry in it has three read-only attributes. `name` is a String, `enabled` is a Boolean, and `permission_policy` is the permission policy for tool execution. The policy is a nested object whose attributes are `always_allow`, `always_ask` and `auto`.

The list sits beside two other attributes of `items.tools.mcp_toolset`: `mcp_server_name`, a String, and `default_config`, the resolved default configuration for all tools from an MCP server. That default block has `enabled` and `permission_policy` but no `name`, whereas each `configs` entry includes one.